At an online education company, the platform team audits instruction packs for Claude bought from vendors but fast-tracks those written by staff. Even for vendor packs, the reviewer opens only the main file and ignores the rest of the folder.

Both shortcuts fall short of the enterprise review checklist for Agent Skills, the directories of instructions and resources that these packs are. The checklist applies before deploying any Skill from a third party or an internal contributor, so a curriculum designer's quiz-writing Skill goes through the same steps as a vendor's.

Its first step is to read all of the Skill directory's content:

- `SKILL.md`
- all referenced markdown files
- any bundled scripts or resources

Later steps include running scripts in a sandboxed environment, checking for adversarial instructions, searching for network calls and verifying that no credentials are hardcoded.